**Q: I'm writing a dispatcher for browser actions that come back from the Claude Messages API. Do the tool call blocks share a common shape, or is each one different?**

They share one. Each browser toolset `tool_use` block, whether it is a `BrowserScrollToolUseBlock`, a `BrowserWaitToolUseBlock` or another member, carries the same six fields:

- `type`, always `"tool_use"`
- `id`, a string
- `caller`, a `ToolUseCaller` that says whether the model invoked the call directly or a server tool did so on its behalf
- `input`, an object specific to the action
- `name`, the action itself, such as `"scroll"`, `"type"`, `"key"` or `"wait"`
- `toolset_name`, always `"browser"`

A dispatcher can therefore check `toolset_name`, branch on `name`, and read `input` according to that action's type, for example `BrowserScrollInput` for `"scroll"`.